Last week's sessions of an architecture firm's floor-plan agent have all ended, and their drawings still sit in the working folders. The administrator assumes that finished work is safe and gets ready to take internet access away from the sandboxes.

That assumption would lose the drawings. Moving an existing Kubernetes install of self-hosted Claude Managed Agents to `egress.mode: closed` permanently deletes the `/workspace` files of every session, finished ones included. Work in this order:

1. Wait for running sessions to finish.
2. Copy out the files that you need.
3. Follow the step "Remove the sandboxes of earlier sessions" from the egress gateway's install instructions.
4. With the `closed` settings in `cma-values.yaml`, upgrade the sandbox chart:

```bash
helm upgrade cma kubernetes/chart --namespace cma -f cma-values.yaml --wait
```

A first install skips all of this. There, the sandbox chart is installed in the usual way with the `closed` values in the file.